The fsi-strip-profile skill in Anthropic's anthropics/financial-services repository (investment-banking plugin) includes a table of exact font sizes for strip profile (company profile) slides. Slide titles are 24pt, bold, in the company brand color. Quadrant headers are 14pt bold with an accent bar. Body and bullet text is 11pt regular weight. Table text is 10pt, or 9pt for dense tables. Chart labels are 9pt and kept short, and source or footer text at the bottom of the slide is 8pt. If text overflows, Claude is told to reduce the font size by 1pt and re-render.